**Q: Picking a cloud and a model for a new project. Where can I run async tools in Claude Managed Agents, and with what?**

The feature is in beta on three platforms: the Claude API, Claude Platform on AWS, and Claude Models on Google Cloud (Anthropic managed). It supports select models:

- Claude Fable 5.2, 5.1 and 5
- Claude Mythos 5.2, 5.1 and 5
- Claude Opus 5.6, 5.5, 5 and 4.8
- Claude Sonnet 5.6, 5.5 and 5
- Claude Haiku 5.5

The Claude API and Claude Models on Google Cloud (Anthropic managed) list all of these. Claude Platform on AWS lists all except the three Claude Mythos models. The required beta header is `managed-agents-2026-04-01`.